To prepare for a core assumption failing, a scientist can write out specific failure scenarios, noting for each the parameter to unfix and two alternatives to move to. That planning sits beside a statement of the one project choice to keep fixed (why it was chosen, the scientist's advantage, what it makes possible) and a list of choices left to float. Together they fill the second page of the Parameter Strategy Document in the Parameter Fixation Strategy skill of Anthropic's bio-research plugin.